**Q: Pulumi plugin for Claude: which skills come with it? Names, please.**

The "What's included" list for the Pulumi plugin in the Claude plugin marketplace shows these six skills:

- `cloudformation-to-pulumi`
- `package-usage`
- `provider-upgrade`
- `pulumi-arm-to-pulumi`
- `pulumi-automation-api`
- `pulumi-best-practices`

Two of them handle migration: `cloudformation-to-pulumi` starts from AWS CloudFormation, and `pulumi-arm-to-pulumi` starts from Azure ARM or Bicep templates. Another two deal with versions, as `package-usage` tracks package versions across stacks and `provider-upgrade` moves a provider to a newer version. The remaining pair concerns writing code: `pulumi-automation-api` covers running Pulumi programmatically, and `pulumi-best-practices` covers writing, reviewing and debugging Pulumi TypeScript/Python programs.